Kwame maintains a four-step loan application. Step 2 asks for identification and step 3 for banking details, and he would like the hidden fields to change as the customer moves along.

The Form Completion Assistant use case in the partner-built Zoom plugin, in Anthropic's knowledge-work-plugins repository, calls this contextual masking. Its sample maps each step of a loan form to the selectors that should be masked from the support agent: nothing on steps 1 and 4, `.ssn, .dob` on step 2, and `.account, .routing` on step 3.

```javascript
function updateMasking(stepNumber) {
  const maskingRules = {
    1: ".none",
    2: ".ssn, .dob",
    3: ".account, .routing",
    4: ".none"
  };
}
```

The sample carries a warning Kwame must plan around: updating the Zoom Cobrowse SDK's settings dynamically requires re-initialization in the current SDK version. The function defines the rules but leaves applying them unwritten.